Sofia, a data engineer at a small travel startup, has been told to get the company's new experimentation account ready. Colleagues need to be invited, the app needs its connection, and the account has to be configured for BigQuery, where the company keeps its data. She has never done this setup before.

The account is on Spotify Confidence, and the Confidence plugin for Claude Code provides guided onboarding for new Confidence accounts. Sofia starts it by running this command and following the setup wizard:

```
/confidence:onboard-confidence
```

The onboarding includes user invitations, SDK client setup and data warehouse configuration, which match her three tasks. An SDK is the software development kit that an app uses to work with a platform. Warehouse configuration covers Snowflake, BigQuery, Databricks and Redshift, so her company's warehouse is among the four.